**Will automated grading let a plausible wrong answer through?**

A finance analyst, Wen, worries that a model grading her team's document assistant will approve anything that sounds right. The end-to-end evaluation recorded in the July 2024 Claude Cookbook guide "Retrieval augmented generation" gives her evidence to inspect. There, Claude 3.5 Sonnet acted as judge, comparing answers from Claude 3 Haiku against reference answers.

It marked an answer incorrect when key points were missing, when the answer addressed a different topic, or when figures were wrong. One answer named the right metric categories (accuracy, cost and speed) and still failed on its numbers:

- Accuracy: it claimed 92%, and the reference gave 89.01%.
- Cost: it claimed $0.03, and the reference gave $0.0004 per request.
- Speed: it claimed 50ms, and the reference gave a 1.61-second 95th percentile response time.

Wen's own references should therefore state the exact figures she wants checked.